A computer action in the Claude Messages API, such as `screenshot` or `scroll`, can be invoked in two ways: the model may call it directly, or a server tool may call it on the model's behalf. Code that needs to know which of the two parties made the call can look at the tool-use block's `caller` field, which has the type `ToolUseCaller`.